**Q: Several subagents are running in the background of my Claude Code session and one is sitting on a permission prompt. Can I stop them all from the keyboard, or must I answer the prompt first?**

You don't have to answer it. The `chat:killAgents` action, bound to Ctrl+X Ctrl+K by default in the `Chat` context (the main chat input area), can be pressed while a background subagent's permission prompt is open. It stops all running background subagents in the current session.

One press is not enough: press the shortcut twice within 3 seconds to confirm. It also has a side effect, since `chat:killAgents` turns off artifact auto-replies for the rest of that Claude Code session.